**Q: The Claude Code usage report response has an `estimated_cost` field. Is that what I'm being charged for the request?**

No. Calls to the Claude Code Analytics API are free, so fetching reports and paging through results costs nothing. The `estimated_cost` object describes the Claude Code usage being reported, not your API call. It appears per model inside `model_breakdown`:

```json
"estimated_cost": {
  "currency": "USD",
  "amount": 113
}
```

The `amount` is in cents USD, so 113 means an estimated $1.13 for that model in that record. What you do need in order to call the API is Admin API credentials, such as a Console Admin API key or an access token with the `org:admin` scope.